A parent organization that wants to see what each of its child organizations spent can group the Claude API's beta cost report by `organization_id`. Every row then identifies the child by UUID in `group.organization_id`; a request that omits this grouping gets null in that field. The parent's report excludes any child that has HIPAA readiness enabled, and it returns a 400 error if all the children do.

```bash
curl -G https://api.anthropic.com/v1/organizations/analytics/cost \
    -H 'anthropic-version: 2026-10-21' \
    -H 'anthropic-beta: analytics-usage-cost-2026-08-24' \
    -H "Authorization: Bearer $ANTHROPIC_API_KEY" \
    -d 'starting_at=2026-09-01T00:00:00Z' \
    -d 'group_by[]=organization_id'
```